A platform team building an internal design-review assistant wants the agent definitions and session records to live in its own storage, beside the rest of its systems. Running only the tools locally doesn't achieve that.

Two similar names matter here. A self-hosted sandbox moves tool execution to your infrastructure while Anthropic operates the Claude Managed Agents service, which is in beta. Self-hosted Claude Managed Agents goes further: you run the whole service, not only the sandboxes, and you store agents, sessions, and session history on your own infrastructure. The second offering matches this team's goal.

By default, each model request still sends the conversation history and tool results to Anthropic. To request access to self-hosted Claude Managed Agents, the team contacts its Anthropic account team.